**The "Take control" option has vanished from Claude's cloud browser. Did I lose the feature?**

Check first whether a page is open in the browser. "Take control" appears only while the cloud browser has a page open, so you won't see it once the browser has stopped. When that happens, ask Claude in your chat or task to open the page again.

After the page is back, open the browser from its card and select "Take control" to do your step, such as signing in. Claude can see what you enter while you're in control. The cloud browser runs on Anthropic's servers and is in beta, rolling out gradually on Pro, Max, and Ultra plans.